**Why is `evaluated_permission` a string in one spot and an object in another? It broke my TypeScript types for Claude Managed Agents events.**

They are two fields that share a name, and both show up when a tool is on the `auto` permission policy. At the top level of the tool-use event, `evaluated_permission` is a string: `"allow"`, `"ask"` or `"deny"`. Inside `evaluation`, it is an object holding the server's determination, and its `type` always equals the top-level string. The object adds a `reason_code` when the outcome is `ask` or `deny`:

```json
{
  "evaluated_permission": "ask",
  "evaluation": {
    "type": "auto",
    "evaluated_permission": { "type": "ask", "reason_code": "indeterminate" }
  }
}
```

Give the two fields separate types and make `reason_code` optional, since an `allow` outcome comes without one.